**I'm converting a Claude API integration to streaming. Can my existing status-code error handler stay as the only one?**

It won't be enough. With a streaming response delivered over server-sent events (SSE), the API can return a 200 and then hit an error partway through. By then the status has already been sent, so the standard HTTP error mechanisms don't apply to that failure. It arrives as an error event in the stream, and the code that consumes the stream has to catch it.

Retries differ too. The SDK retries a failed request up to two times by default, but it doesn't retry an error in a stream. Any second attempt after a mid-stream failure has to come from your own code.